A morning news-digest agent is moving from Claude Fable 5 to Claude Fable 5.1. Its developer has heard that rewriting earlier turns now has consequences, has never met the rule, and wants it explained before touching code.

The `migrate` subcommand of the `/claude-api` skill is the place to start. It explains the preserved-thinking check, in which the Claude API requires each replayed `thinking` block to match the conversation recorded in its `signature`, and it lists the append-only form of each edit: a way to get the same effect without altering what was sent. In the migration from Claude Fable 5 to Claude Fable 5.1, the check is Breaking change 3, described as a three-step check.

Once the rule is clear, `/claude-api preserved-thinking-migration` is its executable form for scanning and fixing the existing agent.